**Deploying Voyage AI models through AWS**

A team that needs embeddings (numerical representations of text for measuring semantic similarity) and wants to obtain Voyage AI models through AWS has a route for that. The seller to look for is MongoDB, whose seller profile carries the models on AWS Marketplace. For the deployment steps, MongoDB publishes a page at https://www.mongodb.com/docs/voyageai/management/aws-marketplace/, titled "Deploy Voyage AI models using AWS Marketplace."